Tracking ID 11126536 identifies a known Microsoft issue: in the Microsoft 365 Admin Center, the Integrated apps page does not recognize admin roles activated through Microsoft Entra Privileged Identity Management (PIM). An admin account whose required role is permanently active, not PIM-eligible, avoids the problem, and self-installation by individual users remains possible. Organizations that use PIM for admin roles meet this failure when deploying Claude for PowerPoint, the Claude add-in for PowerPoint.